Claude Cowork is Anthropic's knowledge work agent. In a June 5, 2026 article introducing a product guide for it, Anthropic called it "our new knowledge work agent." The product lets a user delegate work to Claude, such as turning an answer into a deck, a doc, a spreadsheet or an email, and Anthropic's stated aim is that the user can then focus on more strategic and creative problems.